Amara, a site reliability engineer, installed a Claude Code plugin herself last month. After her company tightened its centrally deployed configuration and she updated Claude Code, one component of the plugin stopped starting, and reinstalling changed nothing.

That component is the plugin's monitors, and the cause is the managed setting `allowManagedHooksOnly`, which limits hook execution to what an organization deploys:

```json
{
  "allowManagedHooksOnly": true
}
```

When the key is `true`, a plugin's monitors don't start unless the plugin is force-enabled, meaning managed settings turn it on through `enabledPlugins`. Blocking monitors this way requires Claude Code v2.1.310 or later.

Amara can't fix it from her own settings file, since `allowManagedHooksOnly` is valid only in managed settings. She asks her administrator to force-enable the plugin in managed `enabledPlugins`, where Claude Code matches it on the full `plugin@marketplace` ID.